# How to Find Ramp in the Claude Marketplace and Read Its Tool List

**Step 1: Open the listing.** Go to claude.com/marketplace/plugins/ramp. The page presents Ramp as a way to analyze spend and handle expenses, bills and approvals in Ramp.

**Step 2: Add it.** Select the "Add to Claude" button, which opens in a new tab.

**Step 3: Count the tools.** The part of the Ramp listing headed "Tools" contains 17 names. Remembering them is easier once they are sorted by how each name begins.

**Step 4: Pick out the `load_` group.** Twelve names start with `load_`, and they appear as one unbroken run in the middle of the list: `load_spend_export`, `load_spend_exports`, `load_purchase_orders`, `load_cards`, `load_limits`, `load_entities`, `load_departments`, `load_users`, `load_memos`, `load_locations`, `load_spend_programs` and `load_vendors`.

**Step 5: Note the five that remain.** Two come before the `load_` run, at the top of the list: `execute_query` and `clear_table`. Three follow it at the bottom: `get_ramp_categories`, `submit_feedback` and `get_current_user`.

**Step 6: Check the total.** Two tools at the start, twelve `load_` tools in the middle and three at the end add up to the 17 tools named on the Ramp listing.